Whenever someone joins, leaves or gets promoted in the sales department, an HR systems engineer named Dana wants team rosters to update automatically. In Zoom Revenue Accelerator, the granular-scopes reference in the Zoom plugin, found in Anthropic's knowledge-work-plugins repository, lists a separate OAuth scope for each roster change. Assign Team Members uses `zra:write:team_members:admin`, and Unassign Team Members uses `zra:delete:team_members:admin`. Unassign Team Managers uses `zra:delete:team_managers:admin`. The fourth scope needs care when copying: the reference lists Assign Team Managers with `zra:write:team_manages:admin`, spelled "manages" rather than "managers". It does not follow the pattern of the unassign scope or of `zra:read:team_managers:admin`, so a string built by guessing from those would differ from what the reference shows.